**All-deferred `tools` arrays and the 400 error**

An all-deferred `tools` array is one in which every entry has `defer_loading: true`. The Claude Messages API rejects such a request with a 400 error unless two conditions hold together: the request sends the `inline-tools-2026-09-15` beta header, and `messages` contains a `tool_addition` block. Meeting only one of them isn't enough. Even when the request is accepted, the first tool defined by value costs one full prompt cache miss, so keeping one non-deferred tool is the better arrangement.